**A Developer or Console key sent to the Claude Academy endpoint**

Someone who already holds a Developer API key or a Console Admin API key may try it for reading Claude Academy enrollments, the records of which members took which courses. Neither kind is accepted: the Admin API takes only an Enterprise Admin API key for this data. The right kind of key also fails if it has been disabled, deleted or cut short. All of these cases make `GET /v1/organizations/academy/enrollments` respond with HTTP 401, which clears once a whole, active Enterprise Admin API key is sent.